**Is Claude Cowork still a desktop-only thing?**

No. On July 7, 2026, Anthropic announced in the claude.com changelog that Claude Cowork is available on web and mobile as well as on desktop. The entry was titled "Claude Cowork is now available on web and mobile," and it named Web and Mobile as the surfaces for the change.

Two labels on that changelog entry describe its scope. It was marked Beta, and the account type was listed as Individual. The announcement's image showed Claude.ai in a browser set to Cowork, next to a phone displaying the Cowork task list.